**Q: Can Claude look at what's inside an MSCI index, or how one is constructed?**

Through the MSCI connector, yes. Anthropic's "Cowork and plugins for finance" announcement introduced an MCP connector for MSCI, a connection that gives Claude direct access to an institutional data platform. It brings MSCI's index data into Claude so that users can access MSCI's proprietary index data. Anthropic lists four areas where users can quickly gain insights: index performance, exposures, constituents and methodologies. The last two match your question. The MSCI connector arrived together with a FactSet connector, adding to the financial MCP connectors already supported.